**Choosing a Claude Academy resource for AI fluency behaviors**

Claude Academy has a tutorial about the behavioral indicators of the 4 Ds of AI fluency. It is designed as a quick reference, and it fits three kinds of need.

*You want the complete set of behaviors.* The Anthropic Education Report: The AI Fluency Index cites a number of AI fluency behaviors. The Claude Academy tutorial offers the full list of them, so a reader who has seen the report mentioned, or who has read it and wants the behaviors gathered together, can turn to the tutorial.

*You know a behavior's name but cannot picture it.* The tutorial helps readers understand what each behavior looks like. Someone who meets an unfamiliar behavior in the AI Fluency Index can look it up there and see how it appears in practice.

*You want something to try at work.* Alongside the behaviors, the tutorial gives specific tactics that people can try in their day-to-day work. This makes it useful to a person who is less interested in the report itself and more interested in concrete steps.

The two resources have different roles. The Anthropic Education Report: The AI Fluency Index is where the behaviors are cited, and the Claude Academy tutorial is the short reference that lists all of them and pairs them with tactics.